**`$.prompt.submit` and `Input` submission in a Claude Code mod**

`$.prompt.submit` is the call that a Claude Code mod's callback has to make if submitting an `Input` should start a turn. A mod is a plugin that can draw its own interface, and `Input` is its text field element. When the user presses Enter in the field, Claude Code calls the JavaScript `onSubmit(value)` callback with the field's text. That submission begins no turn on its own, so a callback that never calls `$.prompt.submit` only handles the text inside the mod.